Retries after a blocked tool call use up part of the turn budget, so frequent denials have a price for a bounded agent. One cause in the Claude Cookbook's scheduled repository reviewer, a Python recipe on the Claude Agent SDK, is a Glob call such as `**/*.{py,md}`, which the `PreToolUse` read-confinement hook refuses. For a repository whose reviews depend on such patterns, the fix is to change the hook: expand the pattern into its alternatives and apply the existing checks to every one of them. The pattern syntax behind these refusals is brace expansion.